A recipe assistant uses prompt caching, and its developer is comparing consecutive requests by hand because the cache isn't behaving as she expects. She would like Claude Platform to do the comparison and asks what it would have to keep.

Cache diagnostics is the related feature, used through `/v1/messages` with `diagnostics`. To compare one request against the next, Anthropic briefly retains a fingerprint made of cryptographic hashes and token-count estimates. Her prompts and Claude's outputs are not stored.

That fingerprint gives cache diagnostics a different rating from prompt caching itself. Prompt caching is "Yes" for zero data retention (ZDR, Legacy and Enterprise Frontier Safeguards) and "Yes" for HIPAA readiness. Cache diagnostics is "Yes (qualified)" for ZDR, meaning a bounded technical artifact is kept briefly so the feature can function, and it is not HIPAA eligible. Adding `diagnostics` therefore changes a request's eligibility even though caching alone does not.